An investment committee member looks at a proposed purchase and suspects that the operating costs are too low. She asks the deal lead how they stack up against similar properties that the firm has already evaluated in Radix.

The deal lead can use `expense-benchmark`, a skill in the Radix Underwriting plugin for Claude. It benchmarks a Radix deal's operating expenses against the deal's 10 closest comparable deals in the same account. Because the comparison set is drawn from that account, the benchmark reflects deals held there.

The matching follows an order. Comparables are matched on year built, building type, asset class and quality, and then on market and size. When the committee member asks how the ten were chosen, the deal lead can cite those criteria in that sequence: the age, type, class and quality of the building first, with market and size after them.